**An old Claude Code session from my desktop app is cluttering the session list on my phone. How do I get it out of there?**

Archive the session in Claude Desktop. It shows on your phone because Remote Control connected it, which places a local or SSH session in the list at claude.ai/code and in the Claude apps on devices signed in to your claude.ai account. When you archive the session in Desktop, Desktop archives its Remote Control copy at the same time, so the session leaves the default session list on those devices. Archiving hides the copy without deleting it, and you can still view or delete it there.